**Filtered list requests in the Claude Tag API: reading the answer**

A filtered list request, sent with every Slack ID parameter that List Slack Channels or List Slack Workspaces takes, answers in one of three ways. One item says that the channel or workspace is set up, with a Claude Tag settings record. An empty list says that it isn't set up under those IDs, though a channel shared with a whole Enterprise Grid might be stored under the Grid's ID. A `404` says that the workspace isn't yours or is a Grid workspace that isn't set up. The API is a Claude Enterprise beta.